Anthropic's account team for your organization needs to hear from you in two Google Cloud Storage cases under Enterprise Frontier Safeguards (beta) customer-owned storage on Claude Platform. One is a bucket whose default key you can't set back to the key it had at activation. The other is a decision to use a different key. In both, make contact ahead of registering a new bucket with a new name and applying a new setup file from a new empty folder.